Datapack-builder, a skill in the investment-banking plugin of Anthropic's financial-services repository, draws a line within acquisition-related costs when normalizing EBITDA. Transaction fees and integration costs are added back, with the specific amounts documented by type and a citation given for each adjustment. Ongoing integration investments, by contrast, are not added back. This is the third of the skill's six common EBITDA adjustments.